Format detection logic is Step 2.2 of datapack-builder, a skill in the investment-banking plugin of Anthropic's financial-services repository that produces Excel data packs. For each data point, Claude is told to decide the number format from its full context by reading the tab name, table title, column header and row label. When Claude is uncertain, the instruction is to examine the original source document. The default is cleaner formatting, summed up as "less is more."